**Connectors in the Admin API, Anthropic C# SDK 13.19.0**

Connectors, Connector Requests and Connector Request Blocks were added to the Admin API in version 13.19.0 of the Anthropic C# SDK, released 2026-12-09. Two further additions came in that version. One was support for the IP allowlist, covering two operations: reading it and replacing it. The other was a set of endpoints for the repositories and plugins of Claude Tag Bundles.